**Q: I assumed an uploaded custom skill goes in the `tools` list of my Claude API request, like any other tool. Is that right?**

No. A custom skill, which is a package of instructions and optional files that you uploaded with `client.skills.create`, is attached through the `container` parameter of `client.beta.messages.create`. In the Claude Cookbook custom Skills tutorial published October 15, 2025, the Anthropic Python SDK request looks like this:

```python
response = client.beta.messages.create(
    container={
        "skills": [{
            "type": "custom",
            "skill_id": skill.id,
            "version": "latest"
        }]
    },
    # ... rest of message parameters
)
```

Inside `container`, the `skills` key holds a list. The entry sets `type` to `"custom"`, `skill_id` to the `id` of the uploaded skill object, and `version` to `"latest"`. The tutorial's test request uses `tools` for something else: the code execution tool.